The team behind a game studio's bug-reproduction agent has an in-house proxy for model calls, and that proxy understands exactly one shape of request. They were about to write a translation shim in front of it. On a self-hosted Claude Managed Agents server with `inference.provider: gateway`, the shim is unnecessary if the proxy speaks one of three formats.

The setting is `inference.gateway.format`, which names the request format that your model gateway (the proxy that receives the server's model calls) accepts. Its values are `bedrock-invoke`, `anthropic-messages`, and `vertex-raw-predict`. It is required and has no default, so the server does not pick one for you.

```yaml
inference:
  provider: gateway
  gateway:
    format: anthropic-messages
```

The matching environment variable is `CMA_INFERENCE__GATEWAY__FORMAT`. This snippet shows only the format; the gateway's URL, model map, and credential supplier are required as well.